**Ways to slice Claude cost, five at a time**

Claude API cost data can be split by who or what incurred it (`actor`, `actor_type`, `api_key_id`, `organization_id`, `rbac_group_id`), by agent activity (`agent_id`, `deployment_id`, `environment_id`, `session_id`), by Project or Slack activity (`claude_project_id`, `claude_tag_category`, `claude_tag_user_id`, `slack_channel_id`), or by `model`, `product`, `context_window`, `inference_geo`, `service_tier` and `speed`, among other dimensions. One request allows five of these, while `cost_type` and `token_type` sit outside that cap. The names go in the `group_by[]` parameter of the beta Get Cost By Dimension endpoint, `GET /v1/organizations/analytics/cost`.